**Auto-approving one shell command in a Claude Agent SDK agent**

Suppose an agent should run `npm test` without asking each time, and you want the approval tied to that command rather than to the whole shell tool. The Claude Agent SDK supports this by scoping an individual tool with a permission rule. For this case the rule names the `Bash` tool with the command in parentheses: `"Bash(npm test)"`.